Kenji, a hobbyist astronomer, built a remote MCP app that shows public meteor-shower forecasts in a chat widget. Nobody needs an account to read the data, but the weather service behind it requires a key. He asks whether he must add a login just to get listed.

According to the directory checklist in the `build-mcp-app` skill of the `mcp-server-dev` plugin (anthropics/claude-plugins-official), he does not. Authless auth, written as `none`, is valid for public-data MCP servers submitted to the Claude connector directory. In that setup the server itself holds any upstream API keys, so Kenji keeps the weather key on his server. Once the authless endpoint is public, the checklist directs builders to another reference in the same skill, `abuse-protection.md`, for guidance on rate limits and IP tiering.